**Overheard at a design review: relaying user input during a tool loop (Claude Messages API)**

**Priya:** Our research agent on `claude-opus-5-6` is halfway through its tool calls and the user types, "include last quarter too." Where does that text go?

**Marc:** After the next tool result, inside a mid-conversation system message, which is a `role: "system"` entry appended to `messages`. Relayed that way, `claude-opus-5-6` can work the addition into the job in progress instead of dropping it for what looks like a new request.

**Priya:** We also route cheaper jobs to Claude Haiku 5.5.

**Marc:** Then branch on the model. On Claude Haiku 5.5 and Claude Sonnet 5.5, the user's words belong in a `text` block that follows the last `tool_result` within that same `user` message.

**Priya:** Could our own rules simply go in user turns as well?

**Marc:** They would be followed, but they would count as the end user's words. A system message counts as ours, the operator's, and prevails when the two disagree. Anything that must hold against a contrary user request takes the `system` role.

**Priya:** And why not edit the top-level `system` field?

**Marc:** The priority is operator-level either way, but that edit costs a prompt cache miss. Appending the message does not.

**Priya:** Last item: we repeat "request independent reads together" after every batch of tool results, and the copies accumulate.

**Marc:** Make it a turn-scoped system message. Each copy renders for one turn and is free from then on, so only the newest reminder reaches the model, and we never have to delete anything from the history.